**The `audience` matcher as a filter against default tokens**

The `audience` matcher on a Workload Identity Federation (WIF) rule requires a Kubernetes token to carry a given audience before it can be exchanged for Claude API access. It works together with the pod's `serviceAccountToken` projection, which must set the identical value. Once both agree, Anthropic rejects the cluster's default-audience tokens.

```yaml
- serviceAccountToken:
    audience: https://api.anthropic.com
    expirationSeconds: 600
    path: token
```

```json
"match": {
  "subject_prefix": "system:serviceaccount:inference:inference-worker",
  "audience": "https://api.anthropic.com"
}
```

Every Kubernetes federation rule should include this matcher.